`setup-token` is the key, inside a Secret named `tunnel-setup`, that holds the setup token on a Helm install of a Claude Enterprise MCP tunnel. During a domain or ID correction where setup created the certificate authority, store the token this way:

```bash
kubectl -n mcp-tunnel delete secret tunnel-setup --ignore-not-found
(
  printf 'Setup token: '; read -rs TOKEN; echo
  [ -n "$TOKEN" ] && printf %s "$TOKEN" |
    kubectl -n mcp-tunnel create secret generic tunnel-setup \
      --from-file=setup-token=/dev/stdin
)
```

Expect `secret/tunnel-setup created`. Substitute another install name for `mcp-tunnel` if you use one. Research preview tunnels need release 3.0.0 or later.